**Porting notes: moving a Managed Agents budget helper from Python to five other SDKs**

A Python helper for Claude Managed Agents (beta) does two jobs. It clears the `budget` (a dollar cap applied to each session) from a deployment by passing `budget=None`, and it inspects agent configurations before creating budgeted sessions. Porting it raises three points.

**The null value.** `None` has no uniform translation:

```text
Go:    Budget: param.NullStruct[anthropic.BetaManagedAgentsBudgetLimitParam]()
Java:  .budget(Optional.empty())
C#:    Budget = null
Rust:  .budget(Nullable::Null)
PHP:   requestOptions: ['extraBodyParams' => ['budget' => null]]
```

TypeScript (`budget: null`), Ruby (`budget: nil`) and the CLI (`--budget null`) stay close to the JSON form `"budget": null`.

**The target of the clear.** Keep deployments and sessions in separate functions. On a deployment, clearing is temporary if you want it to be, since a budget can be set again later. On a session, the same null is final: re-adding a budget after removal returns 400, as does attaching one to a session that was created with none.

**Field names in the price check.** Creating a budgeted session fails with a 400 error when a referenced model has no public list price, so the helper examines the session's agent, the advisor in the agent's multiagent configuration, and every predefined agent under `subagents` or `workflows`. The names change by language:

| SDK | List of predefined agents | Parent fields |
| --- | --- | --- |
| Python | `predefined_agents` | `subagents`, `workflows` |
| Java, PHP | `predefinedAgents` | `subagents`, `workflows` |
| C#, Go | `PredefinedAgents` | `Subagents`, `Workflows` |